**Q: Who gave the talk on evaluating subjective agents at Anthropic's developer event, and when was it?**

The talk was "Evals for subjective, stateful agents," and the speakers were Yikai Zhu and Ajay Arasanipalai, both from Descript. They presented it at Code w/ Claude 2026, which is Anthropic's developer conference. The session took place in San Francisco, USA, on May 7, 2026, in a half-hour slot that ran from 11:30AM to 12:00PM. Keynotes, demos and conversations with the teams behind Claude were recorded at Code w/ Claude 2026 San Francisco and made available to replay.